Copying a working config from a colleague looked like a shortcut for the engineer setting up company logins for a concert-ticketing firm's seat-map agents. The colleague's file, for single sign-on on a self-hosted Claude Managed Agents server, reads:

```yaml
auth:
  issuers:
    - name: okta
      issuer_url: https://login.example.com/oauth2/default
      audiences: [api://cma-server]
      roles:
        - group: cma-admins
          role: admin
        - group: "eng-*"
          role: developer
```

This settings-file entry makes `cma-admins` members administrators and gives `developer` to groups matching `eng-*`.

Before reusing it, she should ask which OpenID Connect (OIDC) identity provider will sign the tokens. Google and GitHub Actions, among others, sign tokens for every customer under one issuer URL. An outsider can therefore obtain a token for her audience, and these `roles` entries aren't safe. With such a provider, she sets `groups_claim` to a claim whose values only her own callers hold, lists each value in quotes without `*` or `?`, deletes the other `roles` entries, and leaves `default_role` unset.